The `deniedMcpServers` managed setting lets an organization block MCP servers in Claude Code. If it blocks the `claude-in-chrome` MCP server, Claude Code skips the install prompt titled "Claude wants to use your browser", which otherwise appears when Claude needs a browser and the Claude in Chrome extension isn't detected. The prompt is also skipped when the organization deploys a `managed-mcp.json` file without allowing Claude in Chrome alongside the managed set.